**Why a server decides the client type in Sign in with Claude**

Signing in with Claude, a feature in beta, sorts OAuth apps into two client types. The sorting question is whether the app has a back end, meaning a server that its developer runs.

An app with such a server is a *confidential client*. The server authenticates the app in one of two ways: with a client secret, or with a signed JWT known as a client assertion (`private_key_jwt`). A desktop, mobile, or CLI app with no server is a *public client*. It presents no credential at all and has no client authentication to set up. One capability follows the same line: Linked billing can be added only by a confidential client.

Browser-only apps are the exception that catches developers. The Claude Console lists browsers under **Public client**, yet the token endpoint doesn't support CORS. An app that runs solely in a browser therefore has to gain a back end and register as a confidential client.

The client assertion deserves a closer look. The developer's identity provider issues this JWT to the back end, and the back end sends it to show that a request to `auth.claude.com` really originates from the app. The token does not check who is holding it: someone who intercepts an assertion can use it until it expires. Its lifetime should be short for that reason, and it has to fit within the issuer's maximum lifetime, which defaults to 1 hour.

| App | Client type | Credential |
|---|---|---|
| Web app with a server | Confidential | Client secret or client assertion |
| Browser-only app | Confidential, after adding a back end | Client secret or client assertion |
| Desktop, mobile, or CLI app without a server | Public | None |